**Q: Anthropic API web search: one lookup per question, right?**

Not necessarily. Anthropic's May 7, 2025 announcement, which covered Claude 3.7 Sonnet, the upgraded Claude 3.5 Sonnet, and Claude 3.5 Haiku, said Claude can operate agentically with the web search tool and conduct multiple progressive searches. In a progressive search, earlier results inform the later queries, which lets Claude do light research and produce a more comprehensive answer. Claude may also refine its queries behind the scenes to deliver a more accurate response. Developers control this multiple-search behavior by adjusting the `max_uses` parameter.